# README: release-agent sample (Python)

This sample drives an agent in Claude Managed Agents, a beta feature with the header `managed-agents-2026-04-01`. It uses async tools, which let the client message the agent while a slow custom tool is running.

## Requirements

- An agent environment.
- The latest version of the Anthropic SDK.
- A credential the SDK can discover. A CLI sign-in works.

No key appears in the code. The client is constructed with no arguments:

```python
from anthropic import Anthropic

client = Anthropic()
```

## Step 1: make the agent

`client.beta.agents.create` accepts a `name`, a `model` and a `tools` list.

```python
deploy_tool = {
    "type": "custom",
    "name": "deploy",
    "description": "Deploy a Git branch to staging",
    "input_schema": {
        "type": "object",
        "properties": {"branch": {"type": "string", "description": "Branch name"}},
        "required": ["branch"],
    },
}

agent = client.beta.agents.create(
    name="Release Agent",
    model="claude-opus-5-6",
    tools=[deploy_tool],
)
print(agent.id)
```

Write down the output. It begins with `agent_`, and you need it for the next step.

## Step 2: make the session

Create a session for that agent with async tools turned on, and save the session's ID, which begins with `sesn_`.

## Step 3: talk to the session

From here on, the session ID is the one that matters. Both event calls expect it as their first positional argument: `stream` to read events, and `send` to post them. `send` additionally takes `events`, a list of event objects.

```python
session_id = "sesn_..."

with client.beta.sessions.events.stream(session_id) as stream:
    client.beta.sessions.events.send(
        session_id,
        events=[{
            "type": "user.message",
            "content": [{"type": "text", "text": "Deploy main to staging."}],
        }],
    )
    for event in stream:
        print(event.type)
```

The stream opens before the message is sent. This loop only prints event types. A full client also runs the `deploy` call, returns its result, and decides when to stop reading.

## ID summary

| Prefix | Object | Used for |
|---|---|---|
| `agent_` | Agent | Creating a session |
| `sesn_` | Session | `events.send` and `events.stream` |